# The two weather tools compared: questions and answers for the TypeScript MCP SDK

An example Model Context Protocol (MCP) server in TypeScript exposes two tools, `get_alerts` and `get_forecast`. Both read from an outside weather service, the NWS API, whose base URL is stored in `NWS_API_BASE`.

**How many requests does each tool make?**
`get_alerts` makes one, to `${NWS_API_BASE}/alerts/active/area/${stateCode}`. `get_forecast` needs two: it first queries `${NWS_API_BASE}/points/{latitude},{longitude}`, with both numbers passed through `toFixed(4)`, reads the forecast URL out of the reply, and then requests that URL.

**How much data does `get_forecast` return?**
Only the next 5 forecast periods are included.

**What happens when a state has no alerts?**
The call succeeds. The text in `content` is `No active alerts for ${stateCode}.` with the code filled in, and `structuredContent: { alerts }` contains an empty list. No error is raised.

**Who stops invalid arguments?**
The TypeScript MCP SDK does, using the constraints declared in each tool's `inputSchema`:

```typescript
// get_alerts
state: z.string().length(2).describe("Two-letter US state code (e.g. CA, NY)"),

// get_forecast
longitude: z.number().min(-180).max(180).describe("Longitude of the location"),
```

A `state` of `"California"` breaks `.length(2)`, and a `longitude` of `200` breaks `.max(180)`. In either case the call is refused before any of the tool's own code executes.

**Can a client learn those limits in advance?**
Yes. The constraints are included in the input schema that the server presents to clients.